**A member can no longer let Claude work without permission prompts**

A software engineer at a transportation agency was asked to restart Claude Desktop, and afterward she couldn't pick the mode that lets Claude skip permission prompts. Her organization's Config page has no **Claude Code** section, so her admin doubted that any setting was involved.

The setting responsible is **Bypass-permissions mode** in Claude for Government, under Config > Integrations. Release 2026.11.10.1 made a breaking change that applied it to Claude Desktop 1.46388.1 or later in every organization. Before then, it covered only organizations whose Config page has a **Claude Code** section. The setting is **Blocked** by default, so members it newly covered were asked to restart.

To give her the mode back, an admin opens Config > Integrations and sets **Bypass-permissions mode** to **Allowed**. She can't use the mode until that happens.